A retired couple always opens their review with the same question: are they still on track? Their advisor wants the answer in the prep notes to match, digit for digit, what the firm's planning software shows.

The plan snapshot in the pre-meeting template of Anthropic's Claude for Financial Advisors plugin is built for that. It sits in the Planning Opportunities section of the client review prep document and names both the planning platform and the date the plan was last updated. It then shows net worth, broken into assets and liabilities; probability of success as a percentage; and each goal with its initial expense and starting year.

The template's rule for these numbers is "Figures exactly as the planning platform returned them, never recomputed." The last-updated date also tells the advisor how current the couple's plan is.